**`enabled` in the Claude Tag API**

`enabled` is a boolean setting that controls whether Claude is on. It belongs to the Claude Tag API, a beta for Claude Enterprise organizations only. The setting can exist at several levels: the Slack channel, its workspace, and the organization's Slack defaults, from nearest to broadest. The nearest level's value applies, and when no level sets it, the value is `true`.

```json
{"settings": {"enabled": true}}
```